Kenji is an identity administrator at a media company. Last quarter he created an application entry in the identity provider for Claude Desktop. Now the engineering group wants developers to sign in to the LLM gateway from Claude Code with their work accounts, and he is tempted to reuse that entry to save a step.

He should create a second one. Company-account sign-in, available in Claude Code v2.1.347 or later, begins with registering Claude Code at the identity provider as a native or public client and copying its client ID. When a client already exists for Claude Desktop, a separate registration for Claude Code lets an administrator turn off either app's sign-in without affecting the other.

Kenji registers the new client and saves its ID, which later goes into the `clientId` field of Claude Code's `inferenceIdpOidc` setting.